Instead of passing a customer to a human, an AI sales agent can gather a name, phone and delivery address and record the order during the chat. A MyChatBot agent does this only when order taking is switched on. Among the tools of the MyChatBot connector for Claude, two are named for this setting: `enable_order_taking` and `disable_order_taking`.